**`anthropic-beta: analytics-usage-cost-2026-08-24`**

`anthropic-beta: analytics-usage-cost-2026-08-24` is the header that every request to the beta Usage and Cost Analytics API must carry. The legacy Usage and Cost API (`/v1/organizations/usage_report/messages` and `/v1/organizations/cost_report`) needed no beta header, so a migrating Claude integration has to add it. Much else survives the move: the credential, the `anthropic-version` header, the names `starting_at` and `ending_at`, the `[]` suffix on array parameters, the pagination field names, the token and cost field names, and the usage bucket widths `1m`, `1h`, and `1d`.